**Worked example: a Code session on a Linux SSH host that won't start**

Priya uses Claude Desktop on 3P on a Windows laptop and runs Code sessions over SSH on a Linux build host. Her company starts Claude Code through a corporate launcher, its own program for that purpose. Sessions on the Windows laptop itself start without a launcher, but sessions on the Linux host go through the one named in the host's Claude Code `managed-settings.json` file.

She opens a Code session on the host and gets the card `Your organization's launcher didn't start Claude Code`. Because the session runs over SSH, the card's title also names the host. She sends her message again, and the identical card appears. Cards about an unaccepted Claude Code version return with every new message, so she stops retrying and reports it to the administrator, Tomas.

The host name in the title sends Tomas to the build host rather than the laptop. He reads the launcher there and sees that it ignores the engine path that Claude Desktop passes and runs a much older copy of Claude Code. That matches the card: a much older version may not recognize an option that Claude Desktop passes, and it can exit at once.

Tomas also knows that SSH hosts have their own checks that can keep a session from starting. They concern the version check on the SSH host, which the launcher has to pass, and a launcher that runs its own copy of Claude Code, as this one does. He edits the launcher to run the engine at the path that Claude Desktop passes, and asks Priya to start a Code session on the host and send a message.